"TLS failure", "Timeout", and "Connection failure" are delivery errors for a Claude API OpenTelemetry destination, the OTLP endpoint that receives spans. "TLS failure" points to a TLS problem, for example with the endpoint's certificate. "Timeout" means that the endpoint didn't respond in time. "Connection failure" means that the API couldn't connect to the endpoint.